**Q: I'm building a chat app on the Claude API and resend the full history every turn. How do I get the conversation itself cached, and not only the system prompt?**

Set a breakpoint, meaning a `cache_control` marker, on the last content block of the turn you most recently appended. For the last user turn, in pseudocode:

```
messages[-1].content[-1].cache_control = {"type": "ephemeral"}
```

Here `messages[-1]` is the final message and `content[-1]` is its final content block. The cached prefix then runs from the start of the rendered prompt through the end of that turn, and each subsequent request reuses the entire prior conversation prefix. Because Claude API prompt caching is a prefix match, this depends on the earlier content keeping the same bytes. Changing something earlier in the prompt invalidates the cache for whatever follows it.